**I'm new to this and trying to picture it. With Enterprise Frontier Safeguards, where do our prompts and responses actually end up, and who controls access and encryption?**

They end up in storage that you bring yourself. Under the zero data retention guarantee of Anthropic's Enterprise Frontier Safeguards (EFS), inputs and outputs are deleted promptly after they're written to your own storage, so neither Anthropic nor your cloud provider keeps a copy. That guarantee applies once EFS is live with your own bucket. You configure your own access policies and audit logging, and you encrypt safety data with your own keys.